**Q: I'm new to the Anthropic Terraform provider, and a few of the deployments I listed come back as paused. Is there anything in the output that tells me why?**

There is. Each entry in `items`, the list returned by the `anthropic_beta_deployments` data source, has an attribute called `paused_reason` that says why the deployment is `paused`. It is non-null exactly when `status` is `paused`, and null otherwise. Inside `items.paused_reason` are two nested attributes, `error` and `manual`, both read-only. The `error` branch leads to the failed run's error, while the nested schema for `manual` lists no attributes. To list only paused deployments, set the data source's optional `status` filter to `paused`.